Claude latency depends partly on factors outside the API levers covered in the Claude Cookbook on latency optimization, which include prompt caching, fast mode and effort. Those outside factors are traffic load, time of day, rate limits, and your network and client. Latency also depends on whether you call the Claude API directly or through a cloud platform, and on which region you use.